A freelance designer has noticed that his project briefs read clearly to him yet leave gaps that surface only once building begins. He would like to be questioned about the unclear parts before anything gets made.

The phase 1 prompt in Anthropic's "How We Claude Code" workshop, kept in the GitHub repository anthropics/cwc-workshops, asks Claude for that kind of questioning. Written for a bill-splitting app, it names the mechanism and the aim together: "interview me in-depth using the AskUserQuestion tool about what to build, focusing on  pulling out any ambiguities to create a spec."

AskUserQuestion is the tool through which Claude is to put its interview questions to the user. The stated focus of those questions is ambiguity, and the end product is a spec, a written product specification. The designer can reuse the wording for his own project, keeping the tool name and the instruction about ambiguities.